Four terminal tabs are open on a graduate student's laptop, each running Claude Code on a different part of her analysis. She can't tell them apart, and she doesn't want to think up a label for each one.

The `/rename` command handles this, thanks to two releases. Claude Code 2.1.41 improved `/rename` so that, when called without arguments, it auto-generates a session name from the conversation context. Claude Code 2.1.47 then made `/rename` update the terminal tab title by default (anthropics/claude-code#25789).

On 2.1.47, she types the bare command in each session:

```
/rename
```

Each session gets a name drawn from its own conversation, and by default the terminal tab title is updated as well.